**Q: How do I shut off every Claude Code plugin at once? I tried a bare `claude plugin disable` and got an error.**

A bare invocation isn't treated as "everything". With neither a plugin name nor `--all`, the command prints `Please specify a plugin name or use --all to disable all plugins` and exits `1`. Add the flag:

```bash
claude plugin disable --all
```

The short form is `-a`. It disables installed plugins and plugins synced from claude.ai, with one exception: any plugin your organization requires is skipped, along with its dependencies. The flag also can't be combined with a plugin name or with `--scope`, so limiting the change to one scope means disabling plugins by name.